The setup file's header doesn't decide the AWS region for customer-owned storage in Enterprise Frontier Safeguards (beta). That file, which the Claude Console's **Connect storage** dialog gives you for an Amazon S3 bucket, may name a region other than the one you entered in the dialog. Create everything in the region you entered. If you typed `eu-west-1` in the dialog and the header shows something else, use `eu-west-1`. A bucket's region can't be changed later.